# How to browse a memory store one directory at a time

A memory store in the Claude API keeps text documents, called memories, at paths such as `/projects/foo/plan.md`. The beta List Memories endpoint can walk those paths like folders.

**Step 1: ask for the top level only.** The `depth` query parameter decides how far below the prefix a listing reaches. Its default, `0`, returns every memory underneath. Send `depth=1` to get direct children only. No larger value is allowed, because 1 is the maximum.

```bash
curl "https://api.anthropic.com/v1/memory_stores/$MEMORY_STORE_ID/memories?path_prefix=/projects/&depth=1" \
    -H 'anthropic-version: 2026-10-21' \
    -H 'anthropic-beta: agent-memory-2026-07-22' \
    -H "Authorization: Bearer $ANTHROPIC_API_KEY"
```

**Step 2: separate documents from markers.** Memories that sit deeper than one level are grouped into `memory_prefix` items:

```json
{ "type": "memory_prefix", "path": "/projects/foo/" }
```

Each marker represents at least one memory whose path begins with `/projects/foo/`. Nothing is stored under the marker itself, so it has no ID. Markers do count toward the page `limit`, just as memories do.

**Step 3: open a directory.** Copy the marker's `path` into `path_prefix` on the next call, giving `?path_prefix=/projects/foo/&depth=1`. Repeat for any markers that come back.

The marker's `path` already ends in `/`, which is the form `path_prefix` requires. When you build a prefix by hand, add that final slash yourself. Matching works on whole path segments: `/notes/` finds `/notes/todo.md` and leaves out `/notes-archive/todo.md`. Because `path_prefix` travels in the request URL, keep secrets and personally identifiable information out of it.